The Claude Code SDKs for TypeScript and Python were both released in Claude Code 1.0.23. For TypeScript, getting started meant importing `@anthropic-ai/claude-code`. For Python, it meant installing a package:

```bash
pip install claude-code-sdk
```

One version earlier, in Claude Code 1.0.22, the SDK's `total_cost` had been renamed to `total_cost_usd`.